**Sample pull request description: trimming conversation history in a Claude API tutoring app**

*Why this change exists*

Our estimated baseline came in well under the monthly bill. We had priced a single turn, and tutoring sessions run for many turns. Growth in multi-turn history that a single-turn estimate leaves out is the usual cause of this kind of gap, so comparing against the bill pointed us at history size. After we modelled whole sessions, history became the lever to examine.

*What changes*

The request builder drops older turns from the conversation history and shortens `system`. The model and `tools` stay as they are.

*Required reading before the diff*

Edits to conversation history, `system` or `tools`, as well as a model switch, call for Anthropic's Preserved thinking page before the change is proposed. That page lists the models that run the preserved thinking check and describes what a failed check does on each one. This diff touches history and `system`, so we read it first and looked up the model we call. The page governs which history edits are valid, and the client-side pruning recipes in the cost guide and cookbook do not account for it.

*Fetch log, copied from the cost report*

| Page | Result | When |
|---|---|---|
| Pricing | fetched | [date, time] |
| Cost Optimization | fetched | [date, time] |
| Preserved thinking | fetched | [date, time] |

Every figure in the attached report names the page it came from directly beside the number. No fetch failed. Had one failed, its row would say so, because the report has to show a reader which pages were actually consulted.